**Q: Which certificate option wins when more than one would work for a Claude Enterprise MCP tunnel?**

Take the first one that fits, in this order:

1. **Your own server certificate**, when the certificate authority (CA) key must stay out of the deployment. You create a dedicated CA, and you issue and renew the certificate.
2. **Your own CA**, when the deployment can't have a setup token or access to `api.anthropic.com`.
3. **Setup token**, when neither of the others fits.

All three give the tunnel stack's proxy, `mcp-proxy`, a server certificate from a CA that the tunnel trusts. Only the first keeps the CA key out of the deployment, and the other two put it there. After choosing, tell your organization's Owner whether you need a setup token.